Sofia inherits an internal tool whose dependencies have been pinned for a while, and she is adding a callback that approves or rejects what the agent tries to do. Before copying a current example, she checks which version of `claude-agent-sdk` is installed, because the answer changes her code.

In the Python Agent SDK, that callback is `can_use_tool`, set in `ClaudeAgentOptions` and passed to `query()`. On versions before 0.2.140, code that uses it must also register a `PreToolUse` hook that returns this value:

```python
{"continue_": True}
```

The hook's purpose is to keep the input stream open for `can_use_tool`. The key is spelled `continue_`, with a trailing underscore. Sofia's pinned version is older than 0.2.140, so she either registers the hook or upgrades to 0.2.140 or later, where the extra hook isn't called for.